**Q: What sequence of Databricks calls would Claude make to stress-test covenants under a 15-25% EBITDA decline?**

In Claude Academy's example private equity firm, Claude might take four steps through the Databricks connectors:

1. Use Genie, the natural-language-to-SQL interface, to identify portfolio companies with debt, focusing on leverage >4x.
2. Call the Unity Catalog function `calculate_normalized_ebitda()` for each high-leverage company to establish a baseline.
3. Run `estimate_debt_capacity()` with 15%, 20%, and 25% decline scenarios for each company.
4. Return to Genie and query historical financials to find companies with deteriorating working capital trends.

Both functions are custom ones configured by the example firm. Claude runs the Unity Catalog functions that your own organization has defined.